Add a Telemetry Destination Workspace, a beta endpoint of the Claude API, takes two path parameters, both strings. `destination_id` is the ID of the telemetry destination and has the form `tdst_...`. `workspace_id` is the ID of the workspace to add and has the form `wrkspc_...`. They appear in the path in that order:

```
POST /v1/organizations/telemetry_destinations/{destination_id}/workspaces/{workspace_id}
```